The incident brief of the `/brief` skill in Anthropic's legal plugin closes with three parts. Recommended Immediate Actions is a numbered list with the most urgent item first:

```
### Recommended Immediate Actions
1. [Most urgent action]
2. [Second priority]
3. [etc.]
```

"Information Gaps" follows and states what is not yet known and needs to be determined. "Sources Checked" comes last and records what was searched and what was not available.